**The 400 that lists "expected tags"**

```text
messages.{i}.content.{j}: Input tag 'fallback' found using 'type' does not match any of the expected tags: {tags}
```

The Claude API returns this message as a 400 `invalid_request_error` when two conditions meet. First, the message history includes a `fallback` content block, which comes from server-side fallback (the beta that retries refused requests on another model). Second, the request carries no `server-side-fallback` beta. Add the beta, such as `server-side-fallback-2026-07-01`, and keep it on every request of that conversation.